A finance analyst at an engineering firm keeps every expense sorted by internal codes the company has used for years. His Claude spending report doesn't line up with those codes, and he wants it to.

For Claude Enterprise organizations, the Admin API for project tags addresses this. It lets an organization set tags on claude.ai projects from its own systems, and Claude Enterprise usage and cost reports then group by those tags. The point is that reports follow the codes the organization already tracks. If the firm's code for one team is CC-4410, its system can tag that team's project with cost_code CC-4410, and the report groups the spend under that value. As of Anthropic's Dec 10, 2026 announcement, the API is in beta and limited to eligible Claude Enterprise organizations.